When a spreadsheet that Claude built needs input from colleagues, the user can share it instead of working on it alone. Teammates then join in, and the user, the team and Claude edit it together. Sharing of this kind is part of Claude Sheets, the Artifacts capability in Claude whose beta Anthropic announced on November 10, 2026.